`IsConverted = false` is the filter that the `crm-autopilot` skill in Anthropic's small-business plugin applies when it searches Salesforce `Lead` records. A person may exist as an unconverted `Lead` instead of a `Contact`, so the skill searches both objects by email. The filter is needed on the Lead side because a converted lead's row persists. Without it, that row would match beside the Contact the lead became.